**What the `speed` field trades away**

`speed` is the Claude API request field that sets fast mode, an option that delivers output faster in exchange for a higher price. Anthropic's latency guidance lists several tradeoff levers, which are changes that give up dollars, capability or answers to save seconds: fast mode, effort, model choice, turning thinking off, and limits on the longest task. Fast mode stands first in that group. The request is still served by the same model, so what the application gives up is money, and capability is not part of the exchange.